**Access types `application` and `passthrough` on Bedrock and Google-managed Google Cloud**

`application` and `passthrough` are the two access types for user profiles, the Claude Platform feature that attributes requests to end customers. Both values work on Amazon Bedrock, and both work on Claude Models on Google Cloud (Google managed). A user profile of either access type can therefore be used when you call Claude through one of these two platforms.